**Translating unattended-run errors into familiar ones**

Marco writes the on-call notes for a team whose pipelines resume Claude Code sessions in git worktrees, the separate checkouts that isolate each session's edits. He knows the messages from interactive use, but the pipeline logs are worded differently.

In non-interactive `claude -p` runs and the Agent SDK, two of the errors map like this:

| Non-interactive error | Interactive message |
| :- | :- |
| `Error: could not verify worktree <path> for this resume, so the resume was aborted...` | `Could not verify` |
| `Error: ...The worktree binding is kept.` | `Could not re-enter` |

The first is a verification failure, usually transient. The second means Claude Code couldn't vouch for the worktree from where it was launched, most commonly from inside the worktree.

Marco also notes the outcome. Both lines begin with `Error:`, so Claude Code refuses the resume and stops. An interactive `Could not verify` resume, by contrast, continues in the current directory without isolation.